A line cook studying part-time for a business degree planned his week on Sunday evening in a chat with Claude on his laptop. On Tuesday, standing at the bus stop after a lunch shift, he wants to check whether tonight holds a study session or dinner with friends, and the laptop is at home.

Because he built the plan with Goony, a weekly planner plugin in the Claude marketplace, he can look it up on the web. Everything planned with Goony also shows up on goonyai.com, which can be viewed on a phone or a laptop. That covers the tasks, fixed events and study sessions that Goony arranged around his shifts.

He visits goonyai.com on his phone and reads the evening's plan there. Back home, the same site shows the week on his laptop.